`list_zapier_connections` and `manage_zapier_connections` are the two Zapier MCP server tools that deal with an app's accounts. The first lists the owner's connected accounts for an app, and the second connects a new account and/or sets the app's default connection. The build-connector skill's Zapier reference in Anthropic's Small Business plugin notes that neither is documented in `docs.zapier.com/mcp/how-tools-work.md`, although its step for connecting an app's account depends on them.